The IT lead at a forty-person game studio has watched Claude Desktop spread across the team. So far he has managed it with a wiki page asking everyone to set things up the same way, and half the staff never read it.

If the studio is on a Team or Enterprise plan, he can manage the desktop app's behavior centrally in three ways. Admin console controls are toggles at https://claude.ai/admin-settings/claude-code, such as whether users can access Claude Code in the desktop app. Managed settings files hold keys that override project and user settings for Claude Code sessions in Desktop. Device management policies are the third route, and some keys name them as a delivery method: `managedMcpServers`, for example, can arrive through Desktop's device management policy.